Pauses between streaming events can occur when the Claude API streams a tool call, since the model produces one complete key-value pair at a time. The events in question hold partial JSON strings and are called `tool_use` deltas, in contrast to text deltas, which hold direct text updates. In the recorded run of the July 2, 2024 Claude Cookbook guide on retrieval augmented generation, the judge, Claude 3.5 Sonnet, marked an answer incorrect for describing both formats but omitting these possible delays.